Claude Models on Google Cloud (Anthropic managed) is an offering in which Anthropic acts as the data processor. Because Anthropic holds that role, the data retention policy for this platform matches the one that governs the first-party Claude API at `api.anthropic.com`. The "Anthropic managed" qualifier matters: Claude Models on Google Cloud (Google managed) is a different offering, where the cloud provider processes the data.